**Reviewing a pull request: a helper method creates a Claude Managed Agents agent and starts a session each time a support ticket arrives. It works. Anything to flag?**

Flag the agent creation. Agents in Claude Managed Agents are persistent, so `client.beta().agents().create` belongs in setup and should stay out of the request path. The helper as written makes a new agent per ticket when one reusable agent is the intended design.

Ask the author to split the Java code in two. A setup step creates the agent once and saves the ID that comes back from `agent.id()`. The ticket handler then passes that stored ID to each `client.beta().sessions().create` call. The recommended way to handle the setup half is to keep the agent definition in a version-controlled file and sync it with the `ant apply` CLI command.